**I pushed `sshTransport` to the Windows registry, but Claude Desktop acts as if it isn't there. Our bootstrap server doesn't mention that key at all, so shouldn't the registry win?**

It doesn't. When a bootstrap response is available, it replaces the registry values for both `sshTransport` (the choice of SSH client) and `sshClientPath` (the path to a specific client program), even when the response omits those keys. The configuration from the Enterprise Admin Console replaces them in the same way. An organization that configures Claude Desktop through either channel has to set the two values there, not only in the registry. Keep in mind that these values also reach the macOS and Linux devices that the server or console serves.